A cluster's Service CIDR matters to the MCP tunnel proxy on Claude Platform (research preview), because the proxy dials only RFC1918 private addresses by default and some managed Kubernetes distributions allocate that CIDR elsewhere. To check, run:

```bash
kubectl get svc kubernetes -n default -o jsonpath='{.spec.clusterIP}'
```

An address outside `10.0.0.0/8`, `172.16.0.0/12` and `192.168.0.0/16` means you should look up the Service CIDR and add it to `upstream.allowed_ips`. Keep the private ranges that other upstream MCP servers use, as the list replaces the default.